**Timeline: How Anthropic's Finance and Strategy Team Adopted Claude Cowork**

The stages below follow Anthropic's own account of the team's progress.

**Before adoption.** Building a dashboard took weeks. An alert would read "revenue down 3%" rather than "revenue down 3% driven by a dip in APAC enterprise renewals." Knowing which warehouse tables to query, and how to read them, depended on two or three people.

**Stage 1: connection.** The team linked Claude Cowork to its data warehouse via MCP (Model Context Protocol) and asked ad-hoc questions against live data.

**Stage 2: four skills.** The team noticed four queries it kept re-running and encoded each as a skill:
- an insight agent that handles ad-hoc questions;
- a financial statements skill that produces standard reports;
- a variance analysis skill that explains deltas instead of only flagging them;
- a dashboard builder that turns a description of what the user wants to see into an interactive HTML dashboard.

**Stage 3: a skill for the whole company.** Anthropic calls this step the team's "true unlock." The team shipped a data skill that anyone at Anthropic can install. It knows the schema, the naming conventions and the quirks of the tables, so a product manager or sales manager can question the warehouse without knowing SQL or which table has the number.

**Reported results.** Anthropic says development velocity moved from weeks to hours and that non-technical team members build interactive dashboards without filing a ticket. When a metric moves, the alert now shows the likely driver next to the number. One account executive built a book-of-business dashboard covering credit usage, per-account ARR (annual recurring revenue), momentum indicators and drill-downs, and his manager uses it to look across every rep on her team.